For market and company data, a financial services firm can connect Claude to nine providers named in Anthropic's financial industry guide: FMP, S&P Capital IQ, PitchBook, Morningstar, MSCI, LSEG, Fiscal.ai, FactSet and Daloopa. For credit and risk data, the guide names three: Verisk, Moody's and Dun & Bradstreet. All twelve appear on Anthropic's list of MCP connectors, which reach a provider's system over the Model Context Protocol.